`explanation` is the optional JSON field in which Claude states why a message is unsafe, and removing it lowers the output tokens of a content moderation system on the Claude API. A binary moderation prompt without the field requests only the verdict and the violated categories:

```
Respond with ONLY a JSON object, using the format below:
{
"violation": <Boolean field denoting whether the message should be moderated>,
"categories": [Comma-separated list of violated categories]
}
```

The same field supplies feedback that helps users understand why their message was flagged, so an application gives up that text when it drops the field.